**No log file on disk? Check the system that runs the server**

Searching for a log file written by the self-hosted Claude Managed Agents server turns up nothing, because the server keeps none. Look in Docker, Kubernetes, or the service manager that runs it, since that system collects the output. Retention is likewise a matter for your log pipeline. All of this follows from the stream that the server writes its log to, which is standard error.